The Claude Desktop offline installer is the Windows package for networks that cannot reach `downloads.claude.ai`. It includes the components that the app would otherwise download from that host. Administrators preparing a fleet for Claude for Government deploy it on such networks in place of the standard package, and a device that already has the standard package follows a separate procedure to replace it with the offline one.